A K-number with clearance date signals the 510(k) pathway, a DEN-number with classification date signals De Novo, and a P-number with approval date signals PMA. For a device still under investigation, Claude instead writes "Investigational device, IDE application submitted/pending", IDE being the investigational device exemption. Alongside this, the protocol gives the FDA class (I, II or III) with its rationale and, if known, the product code. These rules come from the device regulatory classification part of the clinical-trial-protocol skill in anthropics/healthcare.